# Review of a failed advisor upgrade

**What changed.** A coding agent on the Messages API ran Claude Sonnet 5.6 as its executor, the faster model that does most of the generation. It consulted Claude Opus 5.5 through the beta advisor tool for plans. An engineer switched the advisor to `claude-opus-5-6` and left the executor as it was. Requests from the team's workspace then failed.

**What was ruled out.** The pairing was valid, since a Claude Sonnet 5.6 executor accepts both Claude Opus 5.5 and Claude Opus 5.6 as advisors.

**Why it failed.** Claude Opus 5.6 is a Covered Model. Covered Models require 30-day data retention unless the organization qualifies to use them with zero data retention, and that rule holds when the Covered Model is only the advisor. A request fails if the organization or workspace doesn't meet the requirement, and this workspace didn't.

**The mistaken assumption.** The engineer knew that the advisor tool, which is in beta on select models, is eligible for zero data retention. That eligibility comes with a restriction for Covered Models, so it did not remove the requirement attached to Claude Opus 5.6.

**Resolution.** The team set the advisor back to `claude-opus-5-5`. Claude Opus 5.5 is not a Covered Model, and it can advise the same executors as Claude Opus 5.6, so the executor needed no change.

**Follow-up.** Before any future advisor change, the team checks whether the new model is a Covered Model and whether the workspace meets its retention requirement.